The `customize` skill of the Legal Builder Hub plugin, in Anthropic's claude-for-legal repository, instructs Claude to display a grouped map of the user's profile, with a one-line summary of each current value. The map has eight sections: company / who you are, practice profile, installed starter pack, watched registries, update preferences, QA strictness, skill install defaults, and integrations. After listing them, Claude is told to ask what the user would like to adjust.